**Q: What counts as "agent architecture" in Anthropic's FDE playbook?**

It is the subject of Step 03 in the playbook that Anthropic's forward deployed engineering (FDE) team uses to take agents to production. The architecture is designed for the reimagined workflow, meaning the process as it should look with an agent in it. It covers the triggers, the tools, the decision points, the escalation paths, and how the work splits into sub-agents and tools. For patterns, the team points to Anthropic's "Building effective agents," which lists the composable patterns it reaches for first. MCP servers, the runtime and supporting infrastructure are handled separately, in Step 04.